A clinical researcher named Tunde has never opened an AI chat tool. His bioinformatician officemate uses one daily, and he assumes that any training on the subject is written for people like her.

AI Fluency for Scientists (beta), a course on Claude Academy, is intended for both of them. Its audience is working scientists in the life sciences, and it names three kinds: bench, computational and clinical. Tunde falls in the clinical group, his officemate in the computational one, and the technician pipetting down the corridor in the bench group.

Prior background is not a barrier, because the course requires no AI experience. Tunde can start it as a complete beginner, without first learning the tools on his own.